A podcast-transcript search tool has several bugs that break prompt reuse, and its developer wants to rank them by how much cached text each one wastes. Cache diagnostics on the Claude API offers a number for that. The four `cache_miss_reason` types `model_changed`, `system_changed`, `tools_changed` and `messages_changed` each carry an integer called `cache_missed_input_tokens`:

```json
{"type": "system_changed", "cache_missed_input_tokens": 41850}
```

The integer estimates how many input tokens came after the point where the request diverged from the previous one, which shows roughly how much cacheable prefix was lost. A larger value marks a bug worth fixing sooner.

The figure is derived from byte lengths before tokenization, so it indicates magnitude and should stay out of billing calculations. It can differ from `usage.input_tokens` on the same response and occasionally exceeds it.